# Five misreadings of Claude Enterprise Analytics API data

**"Opening Claude Code makes someone active."** A Claude Code session, local or remote, counts only if it is associated with the Claude Enterprise organization and includes tool use or git activity. The other routes to being active for a day are sending at least one chat message in Claude, or having a Cowork session with tool use or message activity.

**"Chat numbers fell, so adoption fell."** Chat and Cowork unified brings Cowork's features into claude.ai chat. When a user starts on it, their usage shifts from the chat and Cowork figures to the unified figures, and prior days are left as they were. Overall active users, total token usage, and total cost do not change.

**"Per-product active counts never overlap."** One person can be counted under chat or Cowork and also under Chat and Cowork unified. Voice mode, for example, can still be reported under chat or Cowork. Activity can also split on the day the feature starts or is turned off for a user, with no guarantee about how. A weekly or monthly window can count the person in both even when the two kinds of activity fell on different days.

**"An upgraded project keeps its ID."** Upgrading archives the classic project, leaves its chats there, and creates a project in the new projects experience under a separate `chan_` ID. It can then show up on both project endpoints, and nothing in the data links the two IDs.

**"Connector rows use the name our admin typed."** The connector usage endpoint normalizes names across sources. Look for `atlassian`, whether the original was `Atlassian MCP server`, `mcp-atlassian`, or `atlassian_MCP`.